**Worked example: a temporary $750 cap, from creation to removal**

An admin at a Claude Enterprise organization billed in USD wants to give member `user_01AbCdEfGh` a $750.00 monthly spend limit for a busy project, then restore the inherited default. The Spend Limits API handles this. It works for Claude Enterprise organizations only, and the admin's Enterprise Admin API key holds both `read:spend_limits` and `write:spend_limits`. The code uses the Python SDK.

Amounts are strings in minor units, so $750.00 becomes `"75000"` cents.

```python
client = anthropic.Anthropic()

spend_limit = client.beta.organization.spend_limits.set(
    scope={"type": "user", "user_id": "user_01AbCdEfGh"}, amount="75000"
)
```

The returned object has `type: "spend_limit"`, an `id` beginning with `spl_`, the timestamps `created_at` and `updated_at`, the `scope`, the `amount`, a `currency` of `"USD"`, and a `period` of `"monthly"`.

Later the admin inspects the row by its ID. This maps to `GET /v1/organizations/spend_limits/{spend_limit_id}`, which returns one configured limit under the read scope.

```python
stored = client.beta.organization.spend_limits.retrieve(spend_limit.id)
print(f"amount: {stored.amount}")
```

Once the project ends, the override is removed through `DELETE /v1/organizations/spend_limits/{spend_limit_id}`, which needs the write scope.

```python
deleted_spend_limit = client.beta.organization.spend_limits.delete(spend_limit.id)
print(f"id: {deleted_spend_limit.id}")
```

The member now falls back to any seat-tier, group, or organization default that applies to them. The delete succeeds because the row is a per-user override. Rows at those broader levels cannot be deleted through this endpoint.